Chasing an obscure build error, Mateo asks Claude Code to read several forum threads and blog posts. He doesn't know who wrote them, and any page might hide text meant to steer an AI assistant. He has thought about pasting in only the paragraphs he has vetted himself.

Claude Code's WebFetch tool has a safeguard for this kind of attack, known as prompt injection, where malicious text tries to override an assistant's instructions. For most WebFetch fetches, a separate model call reads the web page. Claude then receives that call's answer instead of the raw page.

The word "most" is a real limit, since the summary step doesn't cover every fetch. It lowers risk without removing it, so Mateo should keep reviewing any command that Claude suggests after reading the web, and avoid piping untrusted content directly to Claude.